Can Claude work on an .xls workbook, a WebP image or a Markdown (.md) note through the Claude API? Each of them can be uploaded with the Files API and processed in Python by the code execution tool. The list of types, which isn't exhaustive, also includes .xlsx spreadsheets, CSV, JSON, XML, JPEG, PNG and GIF images, and other text files such as .txt and .py.